**One intent, many wordings, one scenario**

"Ready to open a PR", "I think we're done here" and "let's ship this" can all signal the same thing: the user is about to open a pull request. Writing three near-identical bullets for them in a Claude Code agent's "When to invoke" list is discouraged. A single scenario called "Pre-PR sanity check" mentions the alternative phrasings in prose instead. This advice on phrasing variation comes from "Agent Triggering: Best Practices" in the agent-development skill of Anthropic's plugin-dev plugin.